Before walking into a client review, an advisor needs a quick read on the household's standing, the one or two topics likely to drive the discussion, and whatever is waiting on a decision, whether a client's open request or a promise the advisor made. Two or three sentences at the top of the prep document supply this, without judging suitability and without any claim that the rest of the document fails to back up. This opening is the Executive Summary, as specified by the `/pre-meeting` template in Anthropic's Claude for Financial Advisors plugin.